An engineering lead at a logistics startup is checking whether one add-on for Claude could serve his whole team. One engineer builds agents on Cloudflare, another spends the day at the command line, and a third has been asked to make slow pages load faster. He wants to know which topics are covered before recommending anything.

The Cloudflare plugin in the Claude marketplace provides Skills for the Cloudflare developer platform, and its listing names six areas:

- Workers
- Durable Objects
- Agents SDK
- MCP servers
- Wrangler CLI
- web performance

He can compare that list with his team's tasks. The Agents SDK is the entry for the agent builder to look at, the Wrangler CLI is the command-line topic, and web performance matches the slow pages. Workers, Durable Objects and MCP servers are covered by the same plugin's Skills.